**Gave an existing host a jump host. Claude Desktop on Windows still connects without it. Why?**

The host is most likely one that Claude Desktop has kept on its built-in SSH client because the device used that client for it before. A kept host that is given a jump host (an intermediate server that the connection passes through) does move to the OpenSSH client, but not right away. The move happens at the host's first connection after you quit and reopen Claude Desktop.

Until that restart, the built-in client keeps making the connection for the SSH remote session, and it connects to the host without the jump host. Quit the app, reopen it, and connect again.